A newly promoted accounting manager has been handed the company's review of its financial controls and does not know what order the work should follow. The audit-support skill in Anthropic's finance plugin lays out a sequence. It states that SOX Section 404 requires management to assess the effectiveness of internal controls over financial reporting (ICFR), which involves six steps:

1. Scoping identifies significant accounts and relevant assertions.
2. Risk assessment evaluates the risk of material misstatement for each significant account.
3. Control identification documents the controls that address each risk.
4. Testing examines the design and operating effectiveness of key controls.
5. Evaluation assesses whether any deficiencies exist and how severe they are.
6. Reporting documents the assessment and any material weaknesses.

The manager would begin with the account list. The skill does not provide audit or legal advice, and qualified financial professionals should review its assessments.